Ifeanyi Allen built a small dashboard where editors remove outdated style notes from a copy-editing agent's memory store. After each click he wants to show a message such as "removed mem_…", and he needs to know what the server sends back so he can parse it.

A successful call to the Claude API's beta Delete a Memory endpoint returns HTTP 200 with a `BetaManagedAgentsDeletedMemory` object, a short confirmation shaped like this (placeholder values):

```json
{
  "id": "id",
  "memory_id": "memory_id",
  "type": "memory_deleted"
}
```

The `type` field is `"memory_deleted"`. The `memory_id` field holds the `mem_...` ID of the memory that was removed. The third field, `id`, is deprecated in favor of `memory_id`. Ifeanyi checks the status and `type`, then displays `memory_id` in his message.